Ingrid, a robotics engineer, wants Fable 5.2 for a long rewrite of her simulation code. Her colleague got it with a one-word command, but the same command in her session gave her Fable 5.

The difference is how she connects. In Claude Code, the `fable` alias, a short name that needs no version number, gives Fable 5.2. It is selected with `/model fable` in a session or at launch:

```bash
claude --model fable
```

In Claude apps gateway sessions, however, the alias gives Fable 5. Ingrid's sessions go through the gateway, so she selects the model by its ID:

```text
/model claude-fable-5-2
```

Fable 5.2 requires Claude Code v2.1.321 or later. If her installation is older, she runs `claude update` first.